A beekeeping log app lets keepers dictate hive notes, and Claude records them through two tools. One takes a hive number and a weight. The other takes a full inspection with nested objects for each box. The developer plans three sample calls for the first tool and four for the second, and wants to know what that adds to a request.

On the Claude API, sample calls go in the `input_examples` field of a tool definition, and they add to prompt tokens. An example with a few flat values costs about 100 tokens. One with nested objects costs about 200.

The plan therefore comes to roughly 300 tokens for the weight tool and 800 for the inspection tool, about 1,100 in all. Cutting two of the nested examples would save around 400.